Anthropic's `/seo-audit` skill, part of the Marketing plugin in anthropics/knowledge-work-plugins, offers five audit types for search engine optimization (SEO):

- Full site audit, used by default when no type is specified
- Keyword research
- Content gap analysis, which finds topics competitors rank for that the user doesn't
- Technical SEO check, covering crawlability, speed, structured data and infrastructure issues
- Competitor SEO comparison, a head-to-head benchmark against specific competitors